**Q: For my second request after a text editor `view` call, can I send only the `tool_result`, or does the earlier stuff go back too?**

Send it all again. The follow-up Messages API request repeats the `tools` definition, your original prompt and Claude's assistant turn, then adds a `user` message with the `tool_result`. Your application reads the file itself, and `tool_use_id` must equal the `id` of Claude's `tool_use` block. In Python:

```python
response = client.messages.create(
    model="claude-opus-5-6",
    max_tokens=1024,
    tools=[{"type": "text_editor_20250728", "name": "str_replace_based_edit_tool"}],
    messages=[
        {"role": "user", "content": "There's a syntax error in my primes.py file. Can you help me fix it?"},
        {"role": "assistant", "content": [
            {"type": "text", "text": "I'll help you fix the syntax error in your primes.py file. First, let me take a look at the file to identify the issue."},
            {"type": "tool_use", "id": "toolu_01AbCdEfGhIjKlMnOpQrStU",
             "name": "str_replace_based_edit_tool",
             "input": {"command": "view", "path": "primes.py"}},
        ]},
        {"role": "user", "content": [
            {"type": "tool_result", "tool_use_id": "toolu_01AbCdEfGhIjKlMnOpQrStU",
             "content": open("primes.py").read()},
        ]},
    ],
)
```